Why does the cost sheet for testing a tractor dealer's Claude-powered fault-diagnosis assistant disagree with the bill? The sheet has two columns, input tokens and output tokens, yet the app uses caching for a long service manual.

Costing an eval run means pricing every field in Claude's `usage` data from the pilot rows, the handful of trial cases run first:

- Base input and output tokens go at the model's listed rates.
- Cache writes go at 1.25× the input price.
- Cache reads go at the rate for the specific model, since that price differs from model to model.

The provider matters too. Anthropic's first-party Claude API prices don't necessarily apply when the app runs on Bedrock, Vertex or another provider. In that case the developer takes the per-token prices from that provider's rate card.